**Turning on `sshHostProgramsPreinstalled`**

`sshHostProgramsPreinstalled` is turned on by setting it to `true` in the machine-level profile or policy of a device that runs Claude Desktop. The key is for SSH hosts where the remote server and Claude Code are preinstalled. Place it together with your other Claude Desktop keys. If a profile or policy sets this key and nothing else, the local configuration stays in force, but other behaviors on the device change.